**New to Managed Agents here. Do I need two requests, one to open a session and one to give it a task? I'm using Python.**

One request is enough. In Claude Managed Agents, the session create call takes an `initial_events` list, and a `user.message` placed there becomes the agent's first instruction. You still need an agent created beforehand and an environment (the template for the container where tools run), and you pass their IDs:

```python
session = client.beta.sessions.create(
    agent=AGENT_ID,
    environment_id=ENVIRONMENT_ID,
    initial_events=[
        {"type": "user.message", "content": [{"type": "text", "text": "Review the auth module."}]},
    ],
)
```

The method is under the Python SDK's `client.beta` namespace. Because the list is non-empty, the agent loop starts within this call and the session is created in the `running` status.